A financial controller opens a table she has inherited and finds column names that are short abbreviations. She can see the numbers but can't tell what the table represents or what each field means to the business.

What she lacks is semantic context, meaning information about what a piece of data stands for. The Collibra plugin in the Claude marketplace addresses this through Collibra's MCP server, which connects AI assistants to an organization's enterprise data intelligence platform. According to the listing, the server retrieves semantic context for tables and columns. Its tool list includes one tool named for each level: `get_table_semantics` for a table and `get_column_semantics` for a column. Her question about the table as a whole belongs to the first level, and her question about a single abbreviated field belongs to the second.